A link in a changed file can go wrong in several ways: it might be broken or malformed, it might lead to a deprecated resource or old documentation, it might point to a suspicious or potentially harmful site, or it might ignore linking best practices. Those four concerns are the four link quality checks that Claude is asked to run by the Claude Cookbooks link-review command, the file `.claude/commands/link-review.md` in the anthropics/claude-cookbooks GitHub repository.